Tidy folders backfired for a developer of pharmacy inventory software. She grouped her agent's guides by topic in GitHub, and the agent stopped noticing its code review guide. A colleague's shortcut, one guide with no folder at all, was ignored too.

Claude Managed Agents finds repository skills in exactly one layout. When a cloud-sandbox session mounts a repository with the `github_repository` resource, the scan at session start looks one directory level deep under the root `.claude/skills`:

```
.claude/skills/code-review/SKILL.md         discovered
.claude/skills/tools/code-review/SKILL.md   missed (nested deeper)
.claude/skills/SKILL.md                     missed (no skill directory)
```

The fix is to give each skill its own directory directly under `.claude/skills`, following `.claude/skills/<skill-name>/SKILL.md`. She moves `code-review` up a level, her colleague wraps his file in a named directory, and they start a new session, because the scan runs only once, at the start.